**Stages in Gradial's Adoption of Claude**

Gradial automates the operational work between an enterprise marketing brief and a live campaign. Anthropic's case study of the company gives no calendar dates for the stages below.

**At launch: a multi-model foundation.** The team did not tie its product to a single model. Its architecture and agent harness were multi-model from the start, and an orchestration engine sent each task to the best-fit model for the customer's context.

**The hard problem.** The biggest challenge was orchestrating work in which three demands arrived together. A model had to follow conditional instructions precisely, maintain governance across long workflows, and author content inside complex design systems, all at once.

**Testing on real work.** Gradial responded by evaluating models continuously against real customer workloads and choosing the best one for a task. Among its evaluation frameworks was a set of 25 real content execution tasks from enterprise campaign workflows, spread over easy, medium and hard levels. The range ran from adding compliance disclosure components to producing full dynamic web pages and emails with multi-section layouts and table structures.

**Deployment across clouds.** Availability on AWS, Azure and GCP reinforced the choice of Claude. It enabled Gradial to satisfy compliance requirements for highly regulated financial services and healthcare customers. Gradial runs Claude directly as well as through different cloud providers.

**Opus 4.6 and Opus 4.7.** The scale of what Gradial could automate grew rapidly as reasoning improved in these two models. "Workloads that weren't feasible previously became possible," said co-founder and CEO Doug Tallmadge. Agentic automation could now reach environments that had needed heavy manual support, including highly custom CMS architectures, conditional brand rules across business units, and hundreds of component types.